When an integration needs to read what is on a project tag key's list, the Claude API's beta organization endpoints provide a GET request on the key's `values` path. The sort order is based on each value's lower-case form. The name of this operation is List Project Tag Values, and the request puts the key's ID in place of `{project_tag_key_id}`:

```
GET /v1/organizations/apps/project_tag_keys/{project_tag_key_id}/values
```